On a construction firm's site-office network, outgoing connections are blocked unless the destination is approved. A developer's daily-report tool can't reach the Claude API from there, and the foremen can't open claude.ai under the firm's Team plan.

Both need Anthropic's inbound IP addresses, the ones a customer's network connects to. They serve the Claude API, Claude Console and claude.ai, including Team and Enterprise plans. The network administrator allows outgoing connections to:

```text
160.79.104.0/23
153.61.224.0/22
2607:6bc0::/48
```

The first two are IPv4 ranges and the third is IPv6. Claude Console and claude.ai also load resources from other hosts that these ranges don't cover, such as hCaptcha at sign-in. If the report tool used Claude Platform on AWS or Claude Models on Google Cloud (Anthropic managed), these addresses would not apply to its API requests.